**Q: I'm new to Zoom's API. I assumed one general chat scope would cover every Team Chat endpoint, so I could request it once and move on. Is that how it works?**

That assumption doesn't match the guidance in the Team Chat reference of the partner-built Zoom plugin for Claude (anthropics/knowledge-work-plugins). According to that reference, scope names in the Zoom Team Chat API are defined per operation, and they frequently use granular scope names.

The reference therefore tells developers to check the Zoom API Hub operation page for the exact scopes before implementation. If an app calls both `createChannel` and `joinChannel`, for example, look up the API Hub page for each of the two operations. The endpoint tables in the plugin's reference show method, path, summary and operation ID, with no scope column.